A recipe app's developer needs to separate two things in Claude's replies: requests to run a pantry lookup, and the words to show the cook. In the Anthropic Java SDK's beta Messages API, a `BetaMessage` holds content blocks, and one stream pattern filters them by kind. Flat-mapping over `contentBlock.toolUse().stream()` keeps the tool calls, meaning Claude's requests to run your functions. Flat-mapping over `contentBlock.text().stream()` keeps the text blocks, and `textBlock.text()` gives each one's string.

```java
// Tool calls
response.content().stream()
    .flatMap(contentBlock -> contentBlock.toolUse().stream())
    .forEach(toolUseBlock -> IO.println(toolUseBlock.name()));

// Final text
response.content().stream()
    .flatMap(contentBlock -> contentBlock.text().stream())
    .forEach(textBlock -> IO.println(textBlock.text()));
```

The variable `response` comes from `client.beta().messages().create(...)`. Use the first pipeline inside the tool loop and the second after the loop finishes. The snippet prints with `IO.println`, in JDK 25 style; on earlier JDKs, substitute `System.out.println`.